**Gateways in front of Microsoft Foundry or Claude Platform on AWS**

Microsoft Foundry and Claude Platform on AWS both implement the Anthropic Messages format. Claude Code routes to them through dedicated variables, `ANTHROPIC_FOUNDRY_BASE_URL` for Foundry and `ANTHROPIC_AWS_BASE_URL` for Claude Platform on AWS, yet an LLM gateway fronting either one implements the Anthropic Messages format, including `/v1/messages` and forwarding of `anthropic-beta` and `anthropic-version`. Claude Platform on AWS adds one requirement: the gateway must also forward the `anthropic-workspace-id` header, because that platform requires it on every request.